Backend developer Hana moved to a new workstation and couldn't find a coding session about a database migration. The final screen of her export had said nothing about it. The session had been imported onto her old machine earlier, and she hadn't typed in it since.

In Claude Desktop on third-party (3P), an export from a version before 7.37095.0 skips a Code session that the import wizard or the automatic copy added, unless the user sent a message in that session afterward. The export's last screen doesn't list the skipped session, which is why Hana saw no warning.

To get it, she updates the old device to Claude Desktop 7.37095.0 or later, exports again with a date range that covers the session, and imports the new file on the new workstation.